**Public code hosts for marketplace pinning**

The public code hosts are the code-hosting domains that Claude Desktop on 3P regards as public when deciding whether a plugin marketplace needs a pin to install automatically. The list is `github.com`, `gitlab.com`, `bitbucket.org`, `dev.azure.com`, `visualstudio.com`, `codeberg.org`, `sr.ht`, `gitea.com`, `gitee.com`, and `huggingface.co`, and it covers their subdomains too. For a git marketplace, a pin is a full commit SHA in the entry's `ref`, which fixes the version that devices get.